**Q: Once Claude has re-ranked my docs, how do I get the ordered IDs out as a Python list?**

The example `reranker_fn` in the Claude Academy course "Claude with Amazon Bedrock", which asks Claude to reorder retrieved documents by relevance, ends with two lines:

````python
result = chat(messages, stop_sequences=["```"])
return json.loads(result["text"])["document_ids"]
````

The first line gets Claude's response from the `chat` helper function, passing the messages and a single stop sequence of three backticks. The second line takes the response text from `result["text"]`, parses it as JSON with `json.loads`, and returns the value stored under the `document_ids` key. That value is the list of document IDs in Claude's new order.